Removing the barrier of entry to coding depends on the model, in the view of one executive quoted on Anthropic's Problem Solvers page, who said that "the model makes the difference." He went on to claim that Anthropic "continues to have the best coding models on the market." The executive is Michele Catasta, who serves as Replit's President & Head of AI.